# How to Manage User Profiles with the Anthropic Go SDK

User profiles are the resources under `/v1/user_profiles`, and the Anthropic Go SDK (`anthropic-sdk-go`) reaches them through `client.UserProfiles`. Each step below assumes an SDK client named `client`, a `context.Context` named `ctx`, and a params value of the stated type.

**1. Create a profile.** Pass an `anthropic.UserProfileNewParams`. The request is POST /v1/user_profiles, and the result is `*anthropic.UserProfile`.

```go
profile, err := client.UserProfiles.New(ctx, newParams)
```

**2. Read or change it.** With the profile's ID in `userProfileID`, call `Get` with an `anthropic.UserProfileGetParams` or `Update` with an `anthropic.UserProfileUpdateParams`. Both target /v1/user_profiles/{user_profile_id}, `Get` by GET and `Update` by POST, and both hand back `*anthropic.UserProfile`.

```go
current, err := client.UserProfiles.Get(ctx, userProfileID, getParams)
updated, err := client.UserProfiles.Update(ctx, userProfileID, updateParams)
```

**3. Create an action URL for it.** The nested service `ActionURLs` has a single method, `New`. It takes an `anthropic.UserProfileActionURLNewParams`, posts to /v1/user_profiles/{user_profile_id}/action_urls, and returns `*anthropic.UserProfileActionURL`.

```go
actionURL, err := client.UserProfiles.ActionURLs.New(ctx, userProfileID, urlParams)
```

**4. List profiles.** `List` accepts an `anthropic.UserProfileListParams`, calls GET /v1/user_profiles, and returns `*pagination.PageCursor[anthropic.UserProfile]`.

```go
page, err := client.UserProfiles.List(ctx, listParams)
```

**5. Remove the profile.** `Delete` sends DELETE to the single-profile path with an `anthropic.UserProfileDeleteParams`. Its return type differs from the other single-profile calls, because it is `*anthropic.DeletedUserProfile`.

```go
deleted, err := client.UserProfiles.Delete(ctx, userProfileID, deleteParams)
```

Every call also returns an `error`, which you should check before using the first value.